Setting up a brand should cost a business owner no more than one pasted link or one spoken sentence. That principle rules out three requests in Anthropic's Small Business plugin: Claude is not to ask for a hex code, a color picker selection or an uploaded file. An owner who prefers not to set a brand can always answer "Skip" and receive the clean house default look. The rule appears in the brand-style skill, both in its capture step and in its list of what not to do.